An IT coordinator at a private school is asked by teachers whether they may connect the school's HR system, isolved, to Claude. She has two questions: how people sign in, and whether a teacher would see more than they are allowed to see.

The listing for the isolved People Cloud connector in the Claude marketplace answers both. The connector authenticates via OAuth, an authorization protocol, and it only accesses data that the user's role is authorized to see. A teacher's reach through Claude is therefore bounded by that teacher's role.

She should also be careful about promising particular features to staff. The connector's capabilities vary based on the organization's isolved configuration and enabled services, so what teachers at her school can do depends on how the school has configured isolved and which services it has enabled.